**When do a stored attestation activity and the Security posture result count as agreeing?**

In the daily Compliance API check, read a `null` `state` as `in_force`. Take the control's newest stored activity; these cases are a Match and need no action:

- `attested`, `changed`, or `renewed`: `created_at` equals `attested_at`, `state` is `in_force`, and the response `status` pairs with the activity's value.
- `cleared`, or no activity: `attestation` is `null`, unless `status` is `failed` with a `null` `current_value`.
- `lapsed` with `accepted_risk`, `completed`, or `control_failed`: `attestation` is `null`.
- `lapsed` with `accepted_risk`: the attestation still shows, with the earlier activity's time and a `state` of `check_passing` or `setting_changed`.